Owen operates a self-hosted runner whose Claude Code sessions start from a copied config folder. After an update, he sees a warning, and tools that one plugin had approved in advance are turned off. He wonders whether the plugin is broken.

Claude Code 2.1.361 (January 6, 2027) changed sessions with a copied config folder, as on self-hosted runners: some plugins' pre-approved tools may turn off, with a warning. They stay off until two steps are complete.

1. Update or reinstall the plugin on the runner's host.
2. Restart the runner.

Both steps are needed, and the first one happens on the host. The change concerns some plugins rather than all of them, so Owen may find that his other plugins are unaffected.